A developer at a solar installer is preparing the OAuth authorization server for site-survey agents. Its metadata URL redirects to another host, and the token endpoint ends in a query string that selects a realm.

Both details break the requirements for workload authorization grants, the JWTs that a self-hosted Claude Managed Agents deployment signs and trades for access tokens. The authorization server serves RFC 8414 or OpenID Connect metadata with no redirect, and the metadata needs three things:

- the exact `issuer`
- the JWT bearer grant type (RFC 7523) in `grant_types_supported`
- an `https` `token_endpoint` with no query

One more rule covers internal networks. A token endpoint on a private address must share the host of the issuer URL. The installer therefore serves the metadata directly, removes the query, and, if the endpoint is private, puts it on the issuer's host.